A reviewer has just told Diego that the whole approach in his pull request is changing, so he wants Claude to quit pushing fixes right now. Claude is in the middle of editing a file as part of a watch, the ongoing pull request work that Claude Code starts after `/ship`'s review or with `/steward`.

He ends it by typing this at the Claude Code prompt, in the session that runs the watch:

```text
/ship stop
```

Timing matters here. Because Claude is working when he types it, the watch ends only when the current turn does, and anything that Claude pushes or posts during that turn still reaches the pull request. Diego wants nothing more to go out, so he also presses `Esc`, which stops the turn itself.